Missing information in a law clinic case can lead to three different places: back to the client, into legal research, or into a discussion between student and professor. The `/legal-clinic:memo` skill, in the legal-clinic plugin of Anthropic's claude-for-legal GitHub repository, labels unresolved points accordingly as Factual, Legal and Strategic. Its output template shows where the last two go:

```markdown
**Factual:** [list]
**Legal:** [list — these feed /research-start]
**Strategic:** [list — these are for discussion with Professor]
```